Olumide runs the network proxy at an architecture studio. A script that pulls Claude's tool-made files has to pass through it, and the proxy strips any request header that is not on his allowlist. He needs to know which headers to let through.

The script calls the Compliance API's "Download a Claude-generated file" endpoint, `GET /v1/compliance/apps/chats/generated-files/{claude_gen_file_id}/content`. Two headers are listed for it. The first, `anthropic-version`, is a string. The second, `x-api-key`, is also a string, but it is marked optional.

Anthropic's curl example for this endpoint leaves `x-api-key` out. It sends `anthropic-version: 2026-10-21` and carries the key in an `Authorization: Bearer $ANTHROPIC_COMPLIANCE_API_KEY` header. Olumide therefore allows `anthropic-version` and `x-api-key`, and he adds `Authorization` for scripts modeled on that example.